Customize > Skills is where a returning member of a Claude Team or Enterprise organization finds the skills they uploaded earlier. Removal from the organization doesn't delete skills that a user uploaded to their own account. Those that were never shared stay on the account and remain recoverable. Once the user is added back with the same email address, the skills reappear there and the user can download them.